The Messages routes of Claude Models on Google Cloud (Anthropic managed) map one-to-one to Google Cloud IAM permissions:

| Route | Permission |
| --- | --- |
| `POST /v1/messages` | `messages.create` |
| `POST /v1/messages/count_tokens` | `messages.countTokens` |

Both permissions are part of the Claude Admin and Claude User predefined roles. Claude Viewer has neither one, so a viewer can't send a message or count tokens.